To see every matter at a glance, along with its status and a flag on the active one, a user of the litigation-legal plugin (part of Anthropic's claude-for-legal repository) can ask for a table. It is built by going through the `matters/*/matter.md` files, since each matter folder carries a `matter.md`. The command that prints it is:

```
/litigation-legal:matter-workspace list
```